**How to Take a Form from Idea to Analysis with the Jotform Connector for Claude**

The Jotform connector works inside Claude through ordinary conversation. These steps follow a form through its life, using prompts from the connector's Claude marketplace listing.

**Step 1: Say what you want to collect.** Describe the form in plain words, for instance: "Create an employee satisfaction survey with a 1–5 rating scale, department field, and optional comments." Jotform generates a complete form, and you refine it in further messages.

**Step 2: Change the form when needs shift.** Forms can be updated at any time through conversation. You can add, remove and reorder fields, and you can customize layouts and themes. A request to change an existing form looks like this: "Update my IT Support Request form by adding a priority dropdown and department selector."

**Step 3: Look at what comes in.** Submissions are the responses that people send through a form. According to the listing, you can view them in real time and filter them using natural language.

**Step 4: Ask for analysis.** The listing says that the connector can summarize feedback, compare results, identify trends, uncover recurring themes and generate actionable insights from form data. One sample request is: "Analyze submissions from my employee evaluation form and highlight recurring strengths and improvement areas."

Four of the connector's tools carry "submission" in their names: `create_submission`, `list_submissions`, `export_submissions` and `analyze_submissions`.